**Fixing `Credit balance is too low` for a Console organization**

`Credit balance is too low` in Claude Code can mean a Console organization has used up its prepaid credits. Add credits at platform.claude.com/settings/billing. On the same page, consider enabling auto-reload, which refills the balance before it hits zero. You can also set per-workspace spend caps in the Console so that a single project can't drain the organization's balance.